**One oversized answer can block the way back**

A stadium's ticketing assistant pulls seat maps from an MCP server, and some replies run to megabytes. The operator is upgrading self-hosted Claude Managed Agents from 0.16.0 before the season opens and wants the option to return to the old release.

The old limit on a stored MCP result was 100 KiB, while 0.20.0 allows results of up to 8 MiB. If a larger result gets stored and the deployment then rolls back, that result can end its session permanently.

Setting `mcp.max_result_bytes` to `102400` keeps the 100 KiB limit in force. It applies to upgrades from 0.16.0 or earlier where agents use MCP servers. Remove the setting only when two things are true: 0.20.0 is certain to stay, and the servers have enough memory for results of up to 8 MiB.